**Custom skills**

Custom skills are skills that you have created in your organization via the Skills API. In Claude Managed Agents (beta), an agent references one by `skill_id` plus an optional `version`, which defaults to `"latest"`. An entry in the agent's `skills` array takes this form:

```json
{ "type": "custom", "skill_id": "skill_abc123", "version": "latest" }
```